"Do we need a second call to fetch the summary?" asks a developer working on a bike-repair helper, where mechanics chat with Claude through long rebuilds. He has stubbed out a polling function that would retrieve the condensed history after the API produces it.

The stub can go. With threshold compaction, a beta feature of the Claude Messages API, the server summarizes older context partway through an ordinary request once input tokens hit the trigger, which defaults to 150,000 and must be at least 50,000. The result arrives in the API response itself as a `compaction` block. Server-side compaction results are round-tripped statelessly through that response, so the response is where his code picks up the summary.

He opts in by adding a `compact_20260112` edit to `context_management.edits` and sending the `compact-2026-01-12` beta header.